**Git commands for pushing a Claude plugin to GitHub**

`git init`, `git add`, `git commit`, `git remote add`, and `git push` publish a plugin to an empty GitHub repository, where Anthropic's directory can read it. Run them from inside the plugin folder, filling in your own message, owner, and repository name:

```bash
git init -b main
git add .
git commit -m "<message>"
git remote add origin https://github.com/<owner>/<repo>.git
git push -u origin main
```

Afterward, `.claude-plugin/`, `skills/`, and the other plugin files sit at the repository root.